Anthropic's subagent measurement is an internal coding benchmark of 134 repository tasks, each graded pass or fail by tests the agent cannot see. Every task had five attempts in each of three runs. It used Claude Managed Agents' own multiagent orchestration, the `multiagent_20261001` type, with one predefined agent as the subagent and with inline agents and dynamic workflows turned off. Reported costs are token costs at list prices with 5-minute prompt caching, and they exclude session runtime.